Tracing a score movement back to the edit that preceded it requires the edit and its results to be kept together. Eval hill-climbing on a Claude-powered app does this per round: the applied diff goes in `change.patch`, the analyzer's explanation of the change and its reason goes in `change.md`, and the eval output goes in `results.jsonl`, `summary.json` and `traces/<id>_rep<k>.json`. These files share a numbered round folder, `v1/` for the first round, `v2/` for the second, and so on.